A first build of a PR-driven status page has no config to say which repos, author or branch prefix to query. In that case Claude falls back on three defaults: the current working directory's repo, the current GitHub CLI (`gh`) user as author, and the prefix that the project's branches really carry. The config stores them after the build and supplies them from then on, with PR state fetched live every time. These rules belong to the project-artifact skill in anthropics/claude-plugins-official.